**`ClientToken`**

`ClientToken` is a request field of `ExecuteStatement` in the Amazon Redshift Data API. It is an idempotency key, a value that lets the service recognize a repeated request, and it is 1–64 characters long. If a call is retried with the same token within 8 hours, the API returns the original statement `Id` instead of running the statement twice. The example in the redshift-api skill of Anthropic's claude-tag-plugins repository sets it like this:

```json
"ClientToken": "c2f0...-idempotency-uuid"
```